**Q: My task has Claude dragging a slider handle across a webpage. How does dragging work in the browser use tool, and what if a straight press-and-release isn't enough?**

For an ordinary drag, `browser_toolset_20260801` on the Claude API offers `left_click_drag`. Its inputs `from` and `target` are both of type `CoordinateTarget`, so they are coordinates, not element references. Your application presses at `from`, drags to `target`, and releases.

A custom drag is built from two lower-level members used as a pair. `left_mouse_down` presses and holds the left button at a coordinate, and `left_mouse_up` releases it at a coordinate. Each takes a `target` that is a `CoordinateTarget`. All three members accept an optional `tab_id`, which falls back to the active tab.